The feedback loop in Anthropic's AI-native SDLC playbook is Claude's way of checking its own work, and setting it up falls to the engineer running the session. It has no prerequisites. The infrastructure is a test suite and a build that run locally with one command each. Where checking takes a sequence of commands and some environment knowledge, the playbook advises wrapping it in a single target that exits non-zero on failure, such as either of these:

```
make test
npm test
```

Each command is then listed in the Commands section of `CLAUDE.md` with an example of healthy output.